Amara is a graduate student in marine biology who also writes some Python. She has a pile of field reports and wants a program that looks up the relevant passages and hands them to a language model, which then answers her question. She has never built one and wants a simple example to follow.

The pattern she is describing is RAG, short for retrieval-augmented generation, and the chain of steps that does it is called a RAG pipeline. In Anthropic's Claude Cookbooks repository (anthropics/claude-cookbooks), the `third_party/LlamaIndex` folder contains a notebook named `Basic_RAG_With_LlamaIndex.ipynb`. Its purpose is to help developers build RAG pipelines with LlamaIndex, a data framework for LLM-based applications that benefit from context augmentation. It is the first of the six notebooks listed in that folder, so Amara would open that file to begin.